**Why signing up again leads to the same Claude Console organization**

Someone who signs up for the Claude Console a second time and lands in their existing organization has met the limit of one created organization per email address. Belonging to more organizations remains possible through invitations, and the person can switch among them on that email. Starting another organization, however, means signing up with a work email address that Anthropic does not already have registered.